**Q: What's the "destination check" in the vendor-agreement-review skill?**

It's a step before any output is produced, concerned with where the review is going. In this skill from the commercial-legal plugin (anthropics/claude-for-legal), if you have named a destination, such as a channel, a distribution list, a counterparty or "everyone", Claude is to ask whether it sits inside the privilege circle, the group that can receive the material without losing its legal protection. According to the skill, these destinations waive the protection: public channels, company-wide lists, the counterparty or opposing counsel, vendors, and, for work product, clients.